**Highlighting in the Claude Code `/` command menu**

Highlighting is how Claude Code marks the top suggestion in the `/` command menu, the list that filters as you type a slash command. The top suggestion is highlighted only when the letters after the `/` match a command's name or one of its aliases. The match can begin at the start of the name or at a word within it, and the separators `:`, `_`, and `-` are ignored. These highlighting rules require Claude Code v2.1.236 or later.